**Q: My understanding is that Anthropic's client-report skill only shows one combined household return, with nothing per account. True?**

No, it shows both levels. The performance step of the client-report skill, part of the meeting-prep-agent plugin in anthropics/financial-services, has two tables. The household summary has rows for the portfolio, the benchmark and the +/- difference between them, across six periods: QTD (quarter to date), YTD (year to date), 1-year, 3-year annualized, 5-year annualized and ITD (inception to date) annualized.

A second table breaks results down by account, with columns for account, type, value, QTD, YTD and benchmark, plus a total row. Its sample rows are Joint Taxable (Brokerage), John IRA (Traditional), Jane Roth (Roth IRA) and 529 Plan (Education).